**What a fresh self-hosted Claude Managed Agents server won't do yet**

A self-hosted Claude Managed Agents server, which organizations request access to through their Anthropic account team, keeps several outward-facing features closed until an operator opens them in the server's YAML settings file.

Repositories come first. While `git.allowed_hostnames` (`CMA_GIT__ALLOWED_HOSTNAMES`) is empty, no session can have a repository. Each host that you add must be spelled exactly: wildcards aren't accepted, and a parent domain doesn't include its subdomains. An entry means port 443 unless it names another port, as `git.example.com:8443` does.

Writing is a separate switch. Agents can't push until `git.allowed_push_refs` (`CMA_GIT__ALLOWED_PUSH_REFS`) names branches under `refs/heads/`. A trailing `/` opens every branch beneath the entry, and an entry without it opens one branch. No entry permits deleting a branch or changing a tag or any other non-branch ref.

The `web_search` and `web_fetch` tools are off because `web_tools.enabled` (`CMA_WEB_TOOLS__ENABLED`) defaults to `false`. That default turns to `true` once any other `web_tools` setting is present.

Workload authorization grants, in which the server asks an OAuth authorization server for an agent's access token, depend on the file-only list `agent_identity.wag.authorization_servers`, together with the agent identity settings and entries in `mcp.allowed_hostnames`. When the list is missing, new vault credentials of type `wag` are rejected, and calls under a stored one fail.

Repository skills start open instead. `git.repository_skills` (`CMA_GIT__REPOSITORY_SKILLS`) defaults to `true`, so the server tells the agent to look in the `.claude/skills` directory of its session's repositories. Anyone who can commit there can instruct the agent, and `false` doesn't stop an agent that lists the files from finding a skill and following it.